OffDeal, an AI-native investment bank that helps founder-led businesses sell their companies, saw its average deal size rise in 2026. According to Anthropic's case study of the firm, the average climbed from $11M to over $20M that year. OffDeal handles work across every phase of a deal with Archie, a single general-purpose agent built on the Claude Agent SDK.